**`BatchListPageAsync` and `subscribe` in the Anthropic Java SDK**

`BatchListPageAsync` is the page type for message batches on the asynchronous client of the Anthropic Java SDK. The call `client.async().messages().batches().list()` delivers it inside a `CompletableFuture`. On this page, `autoPager()` returns an `AsyncStreamResponse`, and `subscribe` on that object receives the batches from all pages.

```java
import com.anthropic.models.messages.batches.BatchListPageAsync;
import java.util.concurrent.CompletableFuture;

CompletableFuture<BatchListPageAsync> pageFuture = client.async().messages().batches().list();

pageFuture.thenAccept(page -> page.autoPager().subscribe(batch -> {
    System.out.println(batch);
}));
```